# Runbook outline: a contractor team finishes its project

A group of contractors is leaving a company that runs two Claude organizations. In the Claude Enterprise organization, which is for Claude apps such as claude.ai, they are members of a group. In the Claude Console organization, which is for building with the Claude API, their prototype runs on Developer API keys. The IT lead wants the cleanup scripted, because new contractor teams arrive regularly.

**Step 1: secure the credential.** Administration from code always follows one sequence: obtain an Admin API key or token, then call the API suited to the task. If the IT lead isn't an admin in the Claude Console organization, an admin has to be involved, since only admins create Console Admin API keys. On the Claude Enterprise side, an Enterprise Admin API key works through the APIs that its scopes cover.

**Step 2: handle the Claude Enterprise side.** Members and groups are both managed with the Admin API. The documentation topic to read is User management. Groups connect members to custom roles and belong to the parent organization, which holds the linked organizations, so the script's author should treat a group as the parent's object.

**Step 3: handle the prototype's keys.** A Developer API key calls Claude in one workspace or several, a workspace being the unit in which each request runs. These keys are among the objects that the Admin API manages in a Claude Console organization. Because one key can span several workspaces, confirm which teams depend on it before changing it.

Steps 2 and 3 both rely on the Admin API, but on different objects: members and groups in Claude Enterprise, and Developer API keys in the Claude Console organization.